**Getting Claude to run your checks before it commits (Claude Code)**

To have Claude run your own checks immediately ahead of every commit, except commits that change docs or tests, write the checks as a Claude Code skill and name it `verify` or `simplify`. From v2.1.286 onward, the built-in commit instructions pick up either name. The decision is made as the session begins, so by then the skill has to load from an enterprise, personal or project location, remain invocable by Claude, and `includeGitInstructions` must still be on.

```text
.claude/skills/verify/SKILL.md
```